**Decision guide: limiting what goes in and checking what comes back in Claude Code 2.1.271**

Claude Code 2.1.271 added three controls that narrow what is loaded or accepted, and changed one review step. Choose by the situation.

**If a subagent should not read your CLAUDE.md files,** use `omitClaudeMd`. It goes in agent frontmatter or in `--agents` JSON, and it works for custom and plugin subagents. It leaves out the user, project and local CLAUDE.md files. It is the wrong tool for skipping managed policy files, which still load.

**If the file open in VS Code should stay out of your messages,** turn off the Attach Open File setting, which is new in this release. The setting covers the open file only. Text that you have selected continues to be attached.

**If you want to approve one exact command during a plugin install or update,** choose `--accept-command <sha256>` over `-y`. Both `claude plugin install` and `claude plugin update` take the flag. It depends on a previous run with `--json`, because what it accepts is exactly the command that the run displayed.

**If you are asking how a subagent's report is checked in auto mode,** note that the behavior itself changed in 2.1.271. A subagent now returns its report to the caller through a dedicated hand-back call, and the safety classifier reviews that call. Before the change, the subagent's last message was reviewed after the fact.